Dropping a nightly agent's spending cap for one busy week and restoring it afterward is possible in Claude Managed Agents (beta), and neither step is permanent. An update to the scheduled deployment with `budget: null` removes the cap, and a later update can supply one again, just as creation can. A session's own budget follows different update rules. Both edits reach only sessions fired afterward, so a run already in progress holds on to its original cap until that session itself is updated.